**Who wrote Anthropic's piece about what small business owners taught it about AI, and when did it come out?**

The article, titled "What 1,000 small business owners taught us about AI," was written by Lina Ochman, Head of U.S. SMB at Anthropic, and is dated September 10, 2026. SMB refers to small and medium-sized businesses. In the piece, Ochman shares what she learned during the Claude SMB Tour, Anthropic's series of free workshops for business owners, and what is next for the program. It appears on claude.com in the Perspectives category and is filed under the product Claude for Small Business.